Naming the sources to weigh together, and including the goals to measure against, are two practices behind a good account health prompt in Claude Cowork. Listing usage, tickets, NPS and the success plan in one prompt makes Cowork weigh health across product, support, sentiment and goals, not just whichever dashboard you checked last. Placing the success plan and usage export in the working folder, the folder Cowork reads from, means the call is measured against the goals you actually agreed with the customer.